How does a team stop new sessions from using an outdated agent in Claude Managed Agents (beta) while letting its existing sessions carry on? One operation does exactly this and also freezes the agent's configuration as read-only. The decision is final: nothing brings the agent back afterward, because unarchiving does not exist and this is the terminal state. The request, sent with the `anthropic-beta: managed-agents-2026-04-01` header, is ArchiveAgent:

```
POST /v1/agents/{agent_id}/archive
```